The IT coordinator at a design studio has a mixed fleet: Windows laptops with new Outlook, two accounts staff on classic Outlook, and several Macs, one still on macOS 12. He needs to know who can have Claude inside their mail program.

Claude for Outlook runs on three kinds of client:

- Outlook on the web
- Outlook on Windows, both new Outlook and classic Outlook, with a Microsoft 365 subscription
- Outlook on Mac with a Microsoft 365 subscription, on macOS 13.3 or later

With Microsoft 365 subscriptions in place, the Windows users are covered whichever Outlook they prefer, and so are Macs on macOS 13.3 or later. The person on macOS 12 falls below the Mac requirement and should use Outlook on the web in a current browser instead.